**What comes back when an agent is retrieved**

Retrieving an agent through the Claude API's beta Managed Agents endpoint `GET /v1/agents/{agent_id}` (Get Agent) produces one JSON object describing that agent. Its top-level `type` field reads `"agent"`:

```json
"type": "agent"
```

This Managed Agents `agent` object has the type name `BetaManagedAgentsAgent`, which is the name to look for when matching the response of Get Agent to its schema.